Literal instruction following on Claude Sonnet 5 means the model reads a prompt explicitly and as written, most of all at lower levels of the effort parameter. An instruction given for one item is not silently extended to another, and requests that were never made are not inferred. The benefit is precision: this behavior generally performs better in API use cases with carefully tuned prompts, in structured extraction, and in pipelines where predictable behavior is wanted.